**Checking an access tier when Claude Code starts**

A user signed in to Claude Code with a claude.ai account can look next to the model name in the startup header to see an access tier, as long as that tier applies to the model shown. What is displayed there is the user's tier in the Cyber Verification Program, a detail that Claude Code added to the header in release 2.1.332.